When thinking blocks sent back to the Claude API get dropped, the cause isn't always a model switch. The blocks, which hold reasoning from previous turns, may have originated in an account that is not in good standing, and the API is able to drop them on that basis. This account-related drop is part of preserved thinking, which applies to supported Claude models such as Claude Opus 5.6.